**`otlpAttrMaxChars` in Claude Desktop**

`otlpAttrMaxChars` is a managed configuration key for Claude Desktop that sets the telemetry attribute length limit. It takes an integer and first shipped in v2.31226.0, released on 2026-10-08. That spelling is the MDM key name, used for plist or registry deployment. In JSON, for a local file or bootstrap remote configuration, the same setting is `attrMaxChars` inside the `otlp` object, with the placeholder replaced by an integer:

```json
{
  "otlp": {
    "attrMaxChars": "<integer>"
  }
}
```